Claude 4.7 and later models, along with Claude Mythos Preview, can return a 400 error when a Messages API request sends `temperature`, `top_p` or `top_k`, even on API versions earlier than `2026-10-21`. On those earlier versions, the outcome depends on the model. Starting with `2026-10-21`, the error applies to every model. Omitting the three parameters and guiding Claude through prompting is the recommended approach in both cases.